Does a broad Claude Enterprise custom role reach features labeled beta or research preview? The answer depends on which blanket action its `organization` permission carries in the Admin API response. When those features are included along with the rest, the action reads `capability_access_all`. When the grant stops at stable product features, it reads `capability_access_all_ga`. Whichever one appears, it leaves out model access and the `permission_`-prefixed admin-panel permissions, and `inference_hooks_inspection` is granted only if a row names it.